**`bootstrap_url` and `extn.bootstrap_url`**

`bootstrap_url` tells the Office agents add-in where to find the bootstrap endpoint, the organization-hosted JSON endpoint it calls at startup in a direct provider deployment on Microsoft Office (Amazon Bedrock, Google Vertex AI, or a gateway). It is set in the manifest URL parameters or through an Entra `extn.bootstrap_url` claim. If an Entra ID token was acquired, the add-in passes it to the endpoint as a Bearer authorization header, letting the endpoint authenticate the user before returning per-user configuration such as custom OpenTelemetry collector settings.